How far below the quality bar must a candidate score to be cut in the quick first pass of a Claude API latency comparison? The margin is set in advance, for example at the quality noise plus a few points, along with the subset of eval tasks that the quick pass covers. The test for telling configurations (combinations of model, effort and thinking) apart in seconds is also chosen beforehand. Together these make up the fourth decision rule of a measured latency search.